The system prompt for Aisha's event-planning assistant, built on the Claude API, has grown to three screens. It holds month-length tables, a plea to "count days carefully," and a note about what time it probably is. Every wrong RSVP deadline earns another paragraph.

Claude Academy's "Building with the Claude API" course states a principle for this case: when the model has limitations, extend its capabilities through tools rather than trying to work around those limitations in prompts. Tools, which the developer builds and gives to Claude, bridge the gap between what Claude can do naturally and what the application needs. The course's reminder project applies the principle to three gaps: exact time, date addition and setting reminders. Aisha can replace her time note with a tool that gets the current date time, and her month tables with a tool that adds a duration to a date time.